**Our MCP server exposes documents as well as tools. Can Claude actually open those in the desktop app, or does it only see the tools?**

It can open them in Claude Desktop on 3P (the third-party deployment of the desktop app) from version 20.24353.0. In tasks and chats, Claude can list and read the resources, such as documents, that a managed MCP server offers alongside its tools. A managed server is one that your administrator defines in `managedMcpServers`.

Expect an approval prompt ahead of every listing and every read. Tasks that run in the **Skip all approvals** permission mode are the exception: there, Claude lists and reads resources without asking, unless the server's `toolPolicy` has its `"*"` entry set to `"ask"`.